Reviewing results for two repositories, Rafael notices what looks like an inconsistency. Both contain SQL injection, but one is rated High and the other Medium. He is about to write a rule that forces every SQL injection to the same priority.

The difference is how Claude Security, in beta for users on Claude Enterprise plans, is designed to work. It assigns severity (Critical, High, Medium, or Low) per finding, based on how exploitable that finding is in the codebase, not on the category itself. Claude uses the project's threat model, which holds context such as how the code is deployed and who can reach it, to make the assessment. The same category can therefore land at different severities in different repos. SQL injection behind a login is typically High when it lets an attacker read and change data, and Medium when it exposes only a few non-sensitive fields.